The control plane of Claude Managed Agents (beta) covers create and update operations, and in the recommended setup it is owned by the Anthropic CLI, `ant`. Its counterpart is the data plane, meaning the sessions that run with a stored agent ID, and that half is owned by the developer's own code. For a Java application, the split puts version-controlled agent and environment files synced by `ant apply` on one side and calls to `client.beta().sessions().create` on the other.